A webhook handler that receives a `deployment_run.*` event from Claude Managed Agents can look up the run that the event is about. The handler reads `data.deployment_run_id` from the event and places that value in the path of `GET /v1/deployment_runs/{deployment_run_id}`. The response is that one record of a deployment's trigger attempt. This operation, GetDeploymentRun, needs the beta header `anthropic-beta: managed-agents-2026-04-01`.